# Security review notes: three proposals for a key on Claude Platform on AWS

A security engineer reviewed the AWS KMS key policy for a customer-managed encryption key (CMEK) used with Claude Platform on AWS and proposed three edits. The outcome of each follows.

**Proposal 1: add `aws:SourceAccount` beside `aws:SourceArn`.** Rejected. Anthropic's calls to the key send the source ARN and no source account, so this condition makes attaching fail. Wherever it already exists, it has to come out of both service principal statements, with `aws:SourceArn` left in place.

**Proposal 2: drop `aws:SourceArn` to get a stubborn workspace attached.** Rejected. That condition must not be removed. For a policy that doesn't list workspaces, the right step is to confirm that the condition matches the workspace's ARN.

**Proposal 3: list workspaces in the policy.** Accepted, with a change to the team's process. Every workspace that will use the key has to be added to each list in the policy. A workspace that doesn't exist yet can't be listed, so selecting the key during workspace creation fails. New workspaces get created without the key, then added to the policy, and the key is attached afterward.

**How the edit gets tested.** Claude Platform on AWS offers no **Verify** step, so a bad policy shows itself at attach time. Before attaching, print the live policy and compare it with the one on the setup page:

```bash
aws kms get-key-policy \
  --region <REGION> \
  --key-id <KEY_ARN> \
  --policy-name default
```